"Report field mismatch in app code" is an entry in the Zoom plugin's Probe SDK troubleshooting guide, part of Anthropic's knowledge-work-plugins repository. Its symptom is undefined fields when the app parses the Zoom Probe SDK's final report. The guide advises adding a compatibility adapter, code that accepts either field name, for two pairs: `basicInfo` vs `basicInfoEntries`, and `supportedFeatures` vs `featureEntries`. It also advises pinning the SDK version and aligning parser tests to that version.